Bashir researches tiny companies that hardly any analysts follow. His latest summary has no price target, and he asks whether Claude could fill in a sensible guess.

The tear-sheet skill in the S&P Global plugin (anthropics/financial-services on GitHub) rules that out for its Equity Research Tear Sheet: it tells Claude not to fabricate or estimate any consensus figure. The depth of consensus data varies by company and coverage, so the sheet includes whatever the tools return.

When the data exists, an analyst consensus block sits below the estimates table with Mean Price Target, # of Estimates and Buy / Hold / Sell. If price target or recommendation data is unavailable, the block is omitted rather than shown with empty rows. Thinly covered companies may show only revenue and EPS estimates. With no consensus data at all, Consensus Estimates is skipped with the note "Consensus estimates not available."